**Q: I was planning to throw away my prompts after submitting a Claude batch and just read them back out of the results if some get refused. Will that work?**

It won't, because Message Batch results do not contain the original request. To resend a refused request to another model, you need your own copy of the prompt. The link between a result and your copy is `custom_id`, the identifier on each request and result entry. Keep the prompts keyed by that value, as in this Python example:

```python
prompts = {
    "question-1": "How do I prevent buffer overflows in C?",
    "question-2": "What does a firewall do?",
}
```

While looping over `client.messages.batches.results(batch_id)`, fetch the text for a refused entry with `prompts[entry.custom_id]` and use it as the user message in the retry.